# Before and after: repairing one MCP tool declaration

A worker in a Claude Managed Agents self-hosted sandbox (beta, header `managed-agents-2026-04-01`) wraps two internal MCP servers, and each server tool is declared on the agent as a custom tool. The Anthropic SDK's client-side MCP helpers preserve names and descriptions and pass most schemas through unchanged, so repairs fall to the developer.

**Before.** The warehouse server's `create` tool has a Pydantic-generated schema, and the billing server also exposes a tool named `create`.

```json
{
  "type": "custom",
  "name": "create",
  "description": "Create a shipment.",
  "input_schema": {
    "type": "object",
    "title": "CreateShipment",
    "properties": {
      "address": { "$ref": "#/$defs/Address" }
    },
    "$defs": {
      "Address": {
        "type": "object",
        "properties": { "city": { "type": "string" } }
      }
    }
  }
}
```

Two rules are broken. The API rejects reference keywords such as `$ref` anywhere in `input_schema`, including inside a nested property. The name also collides, and names must be unique within the agent.

**After.**

```json
{
  "type": "custom",
  "name": "warehouse_create",
  "description": "Create a shipment.",
  "input_schema": {
    "type": "object",
    "title": "CreateShipment",
    "properties": {
      "address": {
        "type": "object",
        "properties": { "city": { "type": "string" } }
      }
    }
  }
}
```

The `Address` schema now sits inline where the reference was. The new name needs a wrapper that you define yourself: it is registered as `warehouse_create` and calls the server's original `create`.

`title` stayed because the API accepts keywords that MCP servers commonly emit, and `additionalProperties` is another of them. One more check applies to the outermost level of the schema, where `oneOf`, `anyOf`, and `allOf` are rejected. This schema uses none of them.